Because an OAuth client's hosted metadata can carry public key information, a Model Context Protocol (MCP) client that identifies itself by URL is not limited to the "none" setting meant for public clients. It can instead set the `token_endpoint_auth_method` field to `private_key_jwt`. This option is noted in SEP-991, the proposal created 2025-07-07 that brought Client ID Metadata Documents (JSON documents at an HTTPS client_id URL) to MCP. SEP-991 does not reflect protocol changes made after it was finalized.